Spans for Messages API requests on any model, with no entry for Managed Agents: this pattern describes how several platforms support OpenTelemetry in the Anthropic SDK. An application that only sends Messages API calls is fully within the listed support there, while one built on Managed Agents is outside it. The pattern applies to both Bedrock options, Amazon Bedrock and Amazon Bedrock (bedrock-runtime), as well as to Claude Models on Google Cloud (Google managed) and Microsoft Foundry.